`build()`, the call that finishes a builder in the Anthropic Java SDK for the Claude API, checks that required values are present. If a required body parameter or property has not been set, it normally throws an `IllegalStateException`. The SDK offers an override: hand `JsonMissing.of()` (from `com.anthropic.core.JsonMissing`) to the builder method of that parameter, and the parameter is forcibly omitted. Only some required parameters can be dropped this way. On a Messages request, for instance, `create()` and `createStreaming()` still throw when `model` or `maxTokens` is omitted.

```java
MessageCreateParams params = MessageCreateParams.builder()
    .maxTokens(1024L)
    .model(Model.CLAUDE_OPUS_5_6)
    .messages(JsonMissing.of())
    .build();
```